**A closing message that mentions only the final step**

An agent works through a long chain of tool calls, and its last message reports the final action alone, leaving the user without an account of the whole task. During the run, stretches of several minutes may have passed with nothing on screen. The pattern grows more noticeable as effort rises and as the chain lengthens. It reflects a default of Claude Fable 5.1, which writes fewer user-facing updates in long tool-calling turns than Claude Fable 5.